After a hackathon, the developer of a board-game rules assistant clears out hundreds of throwaway agent sessions. The next day she notices that the safety write-ups about some of those sessions are still around, and she wonders whether the cleanup failed.

The cleanup worked. Those write-ups are reviews from risk detection, the feature of self-hosted Claude Managed Agents in which Claude examines agent sessions daily for risky behavior. Reviews are stored in her database, and a review stays there after the session it covers is deleted.

Her cleanup script should therefore not be described as removing everything related to a session, since deleting the session leaves its review in place. The risk detection data handling details explain more about how this data is treated.